**After a quick start in litigation-legal, my config file is full of `[DEFAULT]` tags. Did something fail?**

No, that is the intended result. On the quick start path, the plugin's `/cold-start-interview` skill asks only Part 0 of the interview (role, practice setting and integrations) plus the path branch, then writes the config with `[DEFAULT]` markers on everything else. The defaults cover risk calibration, house style and case-theory scaffolding, and you can start using the commands right away. The skill's closing message explains how to treat them: "When a skill's output feels off, that's usually a default you should tune — it'll tell you which."